A team finishes a project, and its admin wants confirmation that the team's Claude Tag Bundle no longer gives Claude any GitHub access in Slack. The admin reads the Bundle with the beta Claude Tag API (Claude Enterprise organizations only) and finds nothing in either list. That result doesn't settle the question, since the Bundle may still reach a personal account's repositories or hold other unlisted access. What the admin checked were `repositories` and `read_only_repositories`, the write access and read-only lists, and these leave some access out.